**Q: XML tags in prompts: when are they worth it, and what do I use otherwise?**

XML tags are markers such as `<athlete_information>` and `</athlete_information>` placed around a block of prompt content. Anthropic's article "Best practices for prompt engineering for 2026" (November 10, 2025) says modern models are better at understanding structure without them. For most use cases, it says, clear headings, whitespace and explicit language ("Using the athlete information below...") work just as well with less overhead.

The article keeps three cases where tags might still help: extremely complex prompts that mix multiple types of content, situations where you need to be absolutely certain about content boundaries, and work with older model versions.